**What's the `??` and `throw` doing in the C# setup for Claude on Amazon Bedrock? Show me the whole call, please.**

It stops the program with a clear error when `AnthropicBedrockCredentialsHelper.FromEnv()` comes back null. That awaited helper supplies the AWS credentials for `AnthropicBedrockClient`, from the `Anthropic.Bedrock` namespace:

```csharp
using Anthropic.Bedrock;
using Anthropic.Models.Messages;

AnthropicBedrockClient client = new(
    await AnthropicBedrockCredentialsHelper.FromEnv()
    ?? throw new InvalidOperationException("AWS credentials not configured.")
);

var response = await client.Messages.Create(new MessageCreateParams
{
    Model = "global.anthropic.claude-opus-4-6-v1",
    MaxTokens = 256,
    Messages = [new() { Role = Role.User, Content = "Hello, world" }],
});
```

`Model` holds an inference profile ID, here Claude Opus 4.6 on the `bedrock-runtime` endpoint. Models numbered 4.6 or lower don't support API version `2026-10-21` on Bedrock, which the latest SDK sends by default. For them, pin the last major SDK version before that API version.